**Q: How does dragging work with Claude's computer toolset? Is there a way to press the mouse button and let go later?**

The Claude Messages API computer toolset has three relevant actions. `left_click_drag` performs a drag in one call: it clicks and drags the cursor from `start_coordinate` to `coordinate`.

Pressing and releasing are also available separately. `left_mouse_down` presses and holds the left mouse button at the current cursor position, and `left_mouse_up` releases the left mouse button.

Their input types are `ComputerLeftClickDragInput`, `ComputerLeftMouseDownInput` and `ComputerLeftMouseUpInput`. Each call arrives as a `tool_use` block with the action in `name` and `toolset_name: "computer"`.